**Briefing: Profile Monitoring and Review Analysis in Local Falcon for Claude**

*What the plugin is.* Listed in the Claude marketplace, Local Falcon is an MCP server for the Local Falcon AI Visibility and local SEO platform. A user connects Claude to a Local Falcon account in order to follow how businesses show up in AI search results and on traditional map platforms. The listing counts 37 tools, spread over AI visibility tracking, geo-grid rank analysis, competitor intelligence, campaign management, and Google Business Profile monitoring. This briefing covers profile monitoring and review analysis.

*Falcon Guard.* Google Business Profile monitoring is the job of Falcon Guard, the Local Falcon feature that watches those profiles for unwanted changes. The MCP server exposes it through six tools. Four of them manage protection:

- `addLocationsToFalconGuard`
- `pauseFalconGuardProtection`
- `resumeFalconGuardProtection`
- `removeFalconGuardProtection`

The remaining two, `listLocalFalconGuardReports` and `getLocalFalconGuardReport`, handle Falcon Guard reports.

*Reviews analysis.* The server also analyzes reviews, breaking them down in two ways: by sentiment and by topic. The tools for this are `listLocalFalconReviewsAnalysisReports` and `getLocalFalconReviewsAnalysisReport`. Their names follow the same pattern as the Falcon Guard report tools, with one tool that lists reports and one that gets a single report.